Web Search in Claude is an optional source of context when drafting an investment memo. Turning it on gives Claude additional information about the company being evaluated, on top of the data from the financial connectors that the workflow requires. The new Claude experience is an exception: it has no web search toggle, and Claude searches the web when doing so helps. The memo workflow itself uses capabilities available to Claude Enterprise customers.